A strategy analyst is asked each quarter how rival companies are positioning themselves. Her material is scattered across old reports, shared drives and public code repositories, and she wants Claude set up to do this research properly.

Anthropic's "Skills explained" guide, dated March 5, 2026, walks through a research agent for competitive analysis that combines several building blocks. Step 1 creates a Project, a workspace with its own knowledge base, named "Competitive Intelligence." It holds industry reports and market analyses, competitor product documentation, customer feedback from the CRM and previous research summaries, plus project instructions that begin "Analyze competitors through the lens of our product strategy." Step 2 enables Model Context Protocol (MCP) servers for Google Drive, GitHub and web search, which connect Claude to outside data. Step 3 adds a "competitive-analysis" Skill, a folder of instructions Claude loads when relevant.